Errors that disappear silently are ruled out by the first of five error-handling practices in an example Claude Code skill from Anthropic. The other four are logging every error with context, using specific error types, writing error messages that are actionable, and cleaning up resources in finally blocks. The list appears under "Required Practices" in the `code-standards` skill of `code-quality`, the standard plugin example in the plugin-dev plugin of anthropics/claude-plugins-official.